# Worked example: a financial analyst agent with two skills

Suppose a team wants an agent in Claude Managed Agents (beta) that works with Excel spreadsheets and also follows the team's own analysis workflow. Skills, which are reusable file-based packages of domain expertise, cover both needs. Excel handling comes from Anthropic's pre-built `xlsx` skill, present in every workspace without an upload. The workflow is a custom skill that the team has already uploaded, receiving the ID `skill_01AbCdEfGhIjKlMnOpQrStUv`.

Both skills are attached at agent creation. With the Anthropic Python SDK and the model `claude-opus-5-6`:

```python
import anthropic

client = anthropic.Anthropic()

agent = client.beta.agents.create(
    name="Financial Analyst",
    model="claude-opus-5-6",
    system="You are a financial analysis agent.",
    skills=[
        {
            "type": "anthropic",
            "skill_id": "xlsx",
        },
        {
            "type": "custom",
            "skill_id": "skill_01AbCdEfGhIjKlMnOpQrStUv",
            "version": "latest",
        },
    ],
)
```

The first entry sets `type` to `anthropic`, the value for pre-built skills, and identifies the skill by its short name. The second sets `type` to `custom`, the value for workspace-authored skills, and its `skill_id` is the `skill_*` ID from creation.

Only the second entry spells out `version`, yet both resolve to the latest version, because `latest` is the default whenever the field is missing. Either entry could pin a specific version instead, since `version` works for Anthropic and custom skills alike.

The other pre-built skills, `pptx` for PowerPoint, `docx` for Word and `pdf` for PDF, would be attached in the same shape as `xlsx` if the analyst also had to handle those formats.